The Batch API and Claude Managed Agents both involve storage at Anthropic that continues with Anthropic Human Review off. (That setting governs whether Anthropic's team can review automated safety findings.) Anthropic stores batches whether review is on or off, including in workspaces that use Enterprise Frontier Safeguards (EFS). It also stores each Claude Managed Agents session's data, prompts and responses included, and EFS doesn't cover that session data.